# How to Run the Literature Searches in the Problem-Selection Meta-Framework

Skill 9, the Meta-Framework of the scientific-problem-selection skill, guides a researcher through Skills 1-8 of choosing a research problem. It belongs to the bio-research plugin in Anthropic's knowledge-work-plugins GitHub repository. Its literature work relies on PubMed at six points in the workflow.

**Step 1: Know what each search is for.**

- In Skill 1 (Ideation), assess generality, find precedents and gauge competition.
- In Skill 2 (Risk), look for technical feasibility, biological evidence and benchmarks.
- In Skill 3 (Impact), collect field exemplars, evaluation frameworks and benchmarks.
- In Skill 4 (Parameters), seek successful parameter choices and cautionary tales.
- In Skill 6 (Adversity), find productive pivots and upgrade examples.
- In Skill 8 (Integration), gather communication models and comprehensive references.

**Step 2: Apply the five-part search strategy.** Start broad with an overview of the field, then get specific about your exact approach. Look adjacent, at related systems and methods. Find benchmarks that show the state of the art, and identify the competition by asking who else is doing this work.

**Step 3: Keep track of what you find.** The meta-framework suggests these approximate counts:

| Skill | Papers to track |
|---|---|
| Skill 1 | ~10-15 key papers |
| Skill 2 | ~5-10 technical papers |
| Skill 3 | ~5-10 impact exemplars |
| Skill 4 | ~5 parameter lessons |
| Skill 6 | ~3-5 pivot examples |

Together these make a collection of about 30-50 papers, which Skill 9 describes as the project's foundation.